Giving a colleague a role in a Claude Platform workspace means choosing among Workspace User, Workspace Limited Developer, Workspace Developer and Workspace Admin, provided the colleague is an organization user or developer. A fifth role is missing from the choices because nobody can hand it out at the workspace level. It comes only through inheritance from the organization `billing` role, and its name is Workspace Billing.